Four days after go-live, a change manager at a construction supplier drafts an update: "Lots of you have tried the new tool. Keep it up!" It tells hesitant colleagues nothing about what they could get from it.

Week-one communications for Claude Cowork, the Claude product that completes delegated multi-step tasks, should be more concrete. They share early usage tips and quick wins, highlighting specific tasks that users have successfully delegated. The emphasis belongs on the deliverable received, not merely on the fact that someone used Cowork. Early success stories should come from pilot users or from champions, the enthusiastic adopters who support their departments.

Her rewrite says that a purchasing champion delegated a supplier comparison and got back a formatted report ready for a meeting. It closes with the other week-one item: a reminder about training resources and the support channel.